Marta runs IT for a regional furniture retailer. The merchandising team wants an AI assistant inside their spreadsheets and slide decks, but she would like to start with that team alone and be able to pull it back later.

Claude for Google Workspace, a beta extension for Pro, Max, Ultra, Team, and Enterprise plans, adds a Claude sidebar to Google Docs, Sheets, and Slides. Who can install or use it is decided by Google Workspace admins, through Marketplace allowlisting and admin install. Either can be scoped to the whole domain, to groups, or to organizational units, so Marta can limit the rollout to the merchandising group or its organizational unit. If she later changes her mind, uninstalling Claude from the Google Admin console removes it for everyone.